**`input_tokens` when the final breakpoint is on the last user message (Claude prompt caching)**

`input_tokens` in a Claude Messages API usage report counts only the tokens that come after the final cache breakpoint. In the four-breakpoint pattern, `cache_control` marks tools, instructions, RAG documents and lastly the final user message, so almost nothing follows the last marker. The field is near 0 on the first request. It remains near 0 on later requests that add a user message and move the fourth breakpoint onto it.